**`apiServerPort` and `apiServerCIDRs` under Amazon VPC CNI**

`egress.gateway.apiServerPort` and `egress.gateway.apiServerCIDRs`, in `cma-values.yaml`, give the port and addresses of the Kubernetes API endpoint for the egress gateway setup of self-hosted Claude Managed Agents. The gateway is the proxy between sandboxes and the internet. Both settings get special handling when Amazon VPC CNI enforces network policy. Leave `apiServerPort` at `443`. Then run the command below, take the `CLUSTER-IP` that it shows, and add that address to `apiServerCIDRs` as a `/32`.

```bash
kubectl get service kubernetes -n default
```